**Q: I got my first Claude call working with `@anthropic-ai/vertex-sdk`, but its README is pretty short. Is that really everything the library can do, or is there a longer usage guide somewhere?**

There is more to read. The Anthropic SDK for Google Vertex (`@anthropic-ai/vertex-sdk`), the TypeScript/JavaScript library for calling Claude through Google Vertex AI, extends the main Anthropic TypeScript SDK, `@anthropic-ai/sdk`. Because the Vertex library builds on the main one, the main SDK's README is the place to look for further details on how to use it. You can find that README in the `anthropics/anthropic-sdk-typescript` repository on GitHub. Use the Vertex README for Vertex-specific matters, such as the `AnthropicVertex` client and Google Cloud authentication, and the main README for general usage.